# Two Python libraries, two jobs: discovering and calling Claude on Amazon Bedrock

Python developers who use Claude on Amazon Bedrock often install both Boto3 and Anthropic's SDK. One common division has Boto3 discover models and Anthropic's SDK generate text.

Discovery starts with a Boto3 client for the `bedrock` service. Its `list_foundation_models` response contains a `modelSummaries` list, and the `modelId` of each entry is the base model ID of one Claude model available through Bedrock.

```python
import boto3

bedrock = boto3.client(service_name="bedrock")
response = bedrock.list_foundation_models(byProvider="anthropic")
base_ids = [summary["modelId"] for summary in response["modelSummaries"]]
print(base_ids)
```

Base IDs carry no routing prefix, and most regions answer an unprefixed ID with HTTP 400. The prefixed forms, called inference profile IDs, come from the AWS CLI: `aws bedrock list-inference-profiles --region us-west-2` prints those callable from that region.

Generation uses `AnthropicBedrock`, imported from `anthropic`:

```python
from anthropic import AnthropicBedrock

client = AnthropicBedrock(aws_region="us-west-2")

message = client.messages.create(
    model="global.anthropic.claude-opus-4-6-v1",
    max_tokens=256,
    messages=[{"role": "user", "content": "Name three rivers."}],
)
print(message.content)
```

Claude Opus 4.6 belongs to the models numbered 4.6 or lower, which don't support the latest SDK's default API version `2026-10-21` on Bedrock and can return a 400 error for it. Install with `pip install -U "anthropic[bedrock]<2"` for these models.

The `aws_region` argument picks the AWS region that receives the request. Without it, Python consults `AWS_REGION` / `AWS_DEFAULT_REGION`, next the region of the boto3 session or AWS profile (`~/.aws/config` included), and finally raises `ValueError`. The TypeScript client of the same name, from `@anthropic-ai/bedrock-sdk`, is more limited: it checks `AWS_REGION`, defaults to `us-east-1`, and ignores `~/.aws/config` for the region.